**Resuming a long Claude turn that was paused**

To let Claude pick up a long turn that the server paused, send the partial turn back unmodified. With the Python SDK, that means appending the response's content as an assistant message and repeating the request, as the Claude Cookbook's manual zoom-tool loop does. `ZOOM_TOOL` here is that notebook's tool for magnifying image regions.

```python
messages.append({"role": "assistant", "content": response.content})
response = client.messages.create(
    model=model, max_tokens=8192, tools=[ZOOM_TOOL], messages=messages
)
```

The signal for this handling is a Messages API response whose `stop_reason` equals `"pause_turn"`, and it is the first condition the loop tests.